Early access to something Claude can do, ahead of its arrival in the standard API, comes from naming the capability's beta on the request. Experimental features and new model capabilities are both opened this way, and the mechanism is called a beta header. For summarizing a conversation's older turns and resending its newest turns unchanged, which the Messages API offers on select models as keep-tail compaction, the required header value is `compact-2026-09-04`.